**How to Write the Phase Sections of a Science Teacher Plan in `k12-lesson-differentiation`**

Anthropic's `k12-lesson-differentiation` skill organizes its science teacher plan by lesson phase. Each phase is either whole class or tiered, and the two are written differently.

*Whole-class phase.* List the teacher's facilitation moves, the key questions and what not to do. If the lesson is confirmed as OpenSciEd, add a consensus model update move and a reference to the Driving Question Board (DQB).

*Tiered phase.* Follow these steps:

1. Write one sentence under **ALL STUDENTS** for the shared setup: same phenomenon, same materials.
2. Add one `table` block. Three labeled paragraph stacks are never acceptable. The columns are Below (Group A), At (Group B) and Above (Group C).
3. Fill the "Students do" row with fragments, at most 25 words per cell, covering the task path and scaffolds, plus the extension prompt in the Above cell.
4. Below the table, place one note-style `callout` holding the misconception watch and the conferring move, two sentences per level at most. Keep these out of the table cells and out of any paragraph.
5. Write the "Worksheet tasks" row last, at most 40 words per cell. Read that tier's final worksheet from top to bottom and name each printed task in order: investigation and CER (claim, evidence, reasoning) tasks with their printed scaffolds, tier-only add-ons by printed heading, the exit ticket, the "If you finish early" anchor task and the Reflect prompt.

Three prohibitions govern step 5. Items are listed and their text is not restated. Nothing unprinted is named, which rules out "on request" supports. No cell is copied from another tier. The skill's own example of acceptable wording is "Observation sheet (structured), CER paragraph (frame)".